A newsroom wants Claude switched off in one Slack channel used for breaking-news coordination. The developer's workaround was to store nothing for that channel and assume that Claude would be off.

In the Claude Tag API (beta, Claude Enterprise organizations only), the `enabled` setting is a boolean that controls whether Claude is on. Settings live at three levels: the channel, its workspace and the organization's Slack defaults. For `enabled`, the nearest level that sets a value wins, and when none of them sets it, the value is `true`. Storing nothing therefore leaves Claude on unless a broader level turns it off.

The developer should send an explicit `false` with Update Slack Channel:

```json
{"settings": {"enabled": false}}
```

The channel is the nearest level, so its `false` applies even when the workspace stores `true`.